PDF.net is a plugin in the Claude marketplace that connects the pdf.net service to Claude. Its listing carries the short description "Generate and edit pdfs" and an Add to Claude button. Once the plugin is connected, a user can edit existing PDFs, generate new ones and organize them, and all of this work is done from a chat with Claude.